**Pricing and token counting for programmatic tool calling (Claude API)**

Programmatic tool calling is priced the same as code execution, the tool it runs on (version `code_execution_20260120` or later). With this feature, Claude writes code that calls a developer's tools inside a container, and the results return to that code. Those tool results do not count toward input or output token usage. What does count is the final code execution result and Claude's response. A large result that the script reduces to a few printed lines contributes only those lines.